A staffing agency owner is training two new hires and wants to explain which kinds of recruiting requests their Claude add-on has been set up for. She needs a short, accurate inventory rather than a guess.

The Lusha Talent Sourcing plugin, listed in the Claude marketplace, includes three skills. Each skill is a named task with a description of when to use it.

- `keep-a-list-live` reports what changed on a saved candidate list and works the list.
- `leadership-change-sourcing` finds people whose position changed because a senior leader above them left or was replaced.
- `source-movable-talent` sources talent for an open position.

She teaches the trainees to tell them apart by starting point. An existing list of candidates points to the first, an executive's departure or replacement points to the second, and a role that needs filling points to the third.